# Control envelopes in MCP Events webhooks

The Events extension to the Model Context Protocol (SEP-3415, created 2026-10-05, status Final) lets an MCP client subscribe to upstream events. In webhook mode the client registers an `https` callback URL with `events/subscribe`, and the server POSTs to it. Most of those POSTs carry an `EventOccurrence`, the record of one event. Some carry a control envelope instead, which is a message about the subscription itself.

One field separates the two kinds. If the body has a top-level `type`, it is a control envelope, and `type` stands where `eventId` and `data` would be. A body with no top-level `type` is an `EventOccurrence`. Three types exist: `gap`, `terminated` and `verification`.

A `gap` envelope arrives when the server detects, between two refreshes of the subscription, that events were skipped:

```json
{"type":"gap","cursor":"<fresh>"}
```

The cursor is an opaque, server-defined resume position. The client persists the fresh value and handles the message as it would handle `truncated: true`.

A `terminated` envelope has the shape `{"type":"terminated","error":{"code":...,"message":...,"data":...}}`. It reports that the subscription is over, for instance because authorization was revoked, and that the server no longer holds it.

The `verification` envelope carries a `challenge` nonce and is sent before delivery starts to a combination of principal and URL that has not yet been verified.

Envelopes are protected the same way as events. Each is signed and arrives with the Standard Webhooks headers (`webhook-id`, `webhook-timestamp`, `webhook-signature`) plus `X-MCP-Subscription-Id`. The `webhook-id` of an envelope identifies that one message and follows the pattern `msg_<type>_<random>`, which lets a receiver recognize and discard a retry.